A sports-statistics site is designing dropdown menus for an internal Claude usage explorer. The developer's draft offers "league", "article type" and "editor", and a colleague asks which cuts the usage report itself can make.

The usage endpoint `/v1/organizations/usage_report/messages`, in the legacy Usage and Cost API for Claude Console organizations, offers seven dimensions:

- API key
- workspace
- model
- service tier
- context window
- data residency
- speed

Each one serves in two ways. A filter narrows the report to matching usage, as `service_tiers[]=batch` does, and grouping splits the results along a dimension, as `group_by[]=model` does. The dropdowns should list these seven, since league and editor aren't among them. Calls require Admin API credentials. For a newly built explorer, the Usage and Cost Analytics API is the recommended choice; it is in beta and has more grouping and filtering dimensions.